Every quarter, Tomás in procurement brings on a handful of new suppliers. He opens each supplier's documents, copies names into contract templates, retypes the same details into the company's purchasing website, and adds a row to a spreadsheet. It means constant switching between folders and browser tabs.

Cowork, a workspace in Claude, fits this job because Claude works across local files and the browser within one session. From a single folder, Claude reads the vendor tracker, the contract templates and the vendor documents. It generates contracts such as NDAs (non-disclosure agreements) and MSAs (master service agreements), updates the tracker spreadsheet, and fills the intake forms in the procurement portal through Claude in Chrome. Tomás describes the batch once, for example asking for an NDA, an MSA, an onboarding form and a tracker entry for each vendor, and Claude works through the steps.